**I'm new to the compliance feed. An "unarchived" event for a project tag key came with `prompt_on_new_projects`, though nobody edited that setting. Is this a bug?**

No, that is expected. On a `claude_project_tag_key_updated` activity from the Compliance API (`GET /v1/compliance/activities`), `prompt_on_new_projects` is present for exactly two actions: `"prompt_on_new_projects_updated"`, when the setting itself was changed, and `"unarchived"`, when an archived tag key became active again.

The value is true when someone creating a Claude project is now asked for a value for that tag key, a project label such as a cost code. On your unarchive event, it tells you whether people are asked now that the key is active. Other actions, such as `"archived"` or `"allowed_values_changed"`, don't carry a value for it.